**Repeating a refused call only when the user asked for it**

Whether Claude should attempt a refused call a second time became conditional in Claude Code 2.1.331 on November 23, 2026. The instruction Claude receives was changed to say that the call should be repeated only where the user requested that specific call. Hook authors trigger this instruction by giving `retry: true` from a `PermissionDenied` hook.